The ThoughtSpot Spottercode plugin in the Claude marketplace includes three guidance components alongside its Spottercode connector. They are `get-developer-docs-reference`, `get-rest-api-reference` and `get-visual-embed-sdk-reference`. The first covers searching general ThoughtSpot developer documentation, the second covers working with the ThoughtSpot REST API v2, and the third covers embedding ThoughtSpot content in web applications with the Visual Embed SDK.